**Decision guide: what Claude says about a plant system in Claude for Manufacturing**

Skills in the Claude for Manufacturing plugin share one set of reply rules. When a skill depends on a plant system, it checks how the `### Systems` section of the plant profile (the record of the plant's setup made at onboarding) lists that system, then follows these branches.

**Is the system listed as `file`?** That label is the plant's own decision, recorded at onboarding. Claude does not treat the system as "waiting to be connected".

- *The skill is working from the system's exports.* It states this, for example *"NetSuite: from the export, per your profile"*.
- *Data that a connector would have supplied is missing.* Claude points to the export or document that would provide it, by name.
- *The person has not asked about connecting.* Claude gives no connector setup steps and does not say that the system "needs authorising".
- *The person asks how to connect it.* This is the one condition under which setup steps for a `file` system are given.

**Is the system listed as `live`, yet not live in the current session?** The rules handle this as a separate case with two actions. Claude first says that the system is not live right now. It also gives the system's setup row, word for word, from this file:

```
../skills/custom-connector/reference/known-systems.md
```

The profile's label therefore decides the reply. An absent connection leads to a named export or document for a `file` system and to a setup row for a `live` one.